Agents with the `multiagent_20261001` multiagent type have dynamic workflows (beta) unless their definition turns them off, and a self-hosted Claude Managed Agents server ships with the feature on. Such an agent can start a workflow run, the background execution of a script it wrote, without anyone requesting one. The consequence shows up at rollback time: once a first run has happened, whether it succeeded or failed, a release that predates dynamic workflows can't start on the database.